**Are spaces trimmed from string arguments in a tool call?**

They are not stripped, according to the instructions that the Claude API gives the model when a request contains `tools`. Those instructions separate two groups of parameters: scalars and strings are specified as is, and objects and lists use JSON format. They add that regular expressions parse the output and that valid XML isn't expected. All of this text sits ahead of the JSON Schema tool definitions in the tool use system prompt that the API constructs.